**We're switching a service from SigV4 to an API key on Claude Platform on AWS. Its role already has `CountTokens` and `ListModels`. Anything to add?**

Add `aws-external-anthropic:CallWithBearerToken`. It is the authentication-layer permission that lets a principal authenticate with an API key (a bearer token) rather than AWS SigV4 request signing.

Leave the existing actions in place. `CallWithBearerToken` maps to no route, so it covers how the caller authenticates and says nothing about which endpoints the caller may use. For your service the set looks like this:

```text
aws-external-anthropic:CallWithBearerToken   (no route)
aws-external-anthropic:CountTokens           POST /v1/messages/count_tokens
aws-external-anthropic:ListModels            GET /v1/models
```

If the key holder later needs another endpoint, such as `POST /v1/messages`, grant that route's action (`CreateInference`) as well.